**Q: Adding one response header seems trivial to me. Why would anyone argue MCP servers need a way around WWW-Authenticate?**

It stops being trivial at scale, according to the rationale of Model Context Protocol (MCP) proposal SEP-985 (2025-07-16). Many large-scale, dynamic, multi-tenant environments run a centralized authentication service apart from the backend resource servers. Separation of concerns and infrastructure complexity make it hard to inject WWW-Authenticate headers from those backends. If the header were the only route to the OAuth 2.0 protected resource metadata, components would carry significant communication overhead, especially with hundreds or thousands of MCP instances being created and destroyed dynamically. Discovery through a well-known URL was proposed as the practical alternative. SEP-985 is Final and historical, so the current MCP specification and changelog define what applies now.